CoinMarketCap MCP, the toolset of the CoinMarketCap plugin in the Claude marketplace, gives access to current market data for cryptocurrencies. Its listing names three kinds in one sentence: real-time price quotes, global market metrics, and BTC/ETH dominance data, where BTC and ETH are the tickers for bitcoin and ether. Among the global market metrics, the listing mentions the Fear and Greed Index by name.